After a weekend spent documenting a flaw in a command-line utility, a hobbyist programmer gets a short reply: the maintainer disagrees and is closing the report. He starts typing a heated rebuttal.

The last of Anthropic's six rules for vulnerability reports, in "Preparing your security program for AI-accelerated offense", covers this moment. Reporters should defer to the maintainer's judgment, and if the maintainer declines the report, they should make peace with that. Anthropic explains: "The goodwill from being easy to work with is worth more than winning an argument over one bug." Following that advice, the programmer deletes the rebuttal and accepts the decision. The same list asks reporters to do their part beforehand, with a plain-language summary, a walk through the code path, a working reproduction and a proposed patch.